Tomasz wrote a writing assistant for a newsroom and installed a dozen packaged workflows for it. The model never uses them unless an editor names one, because nothing tells it that they exist.

What he is missing is the catalog, tier 1 of progressive disclosure in Agent Skills. Agent Skills is the open standard in which a skill is a directory with a `SKILL.md` file, and progressive disclosure is its three-tier strategy for loading skill content in stages. The catalog holds only each skill's name and description, and the agent loads it at session start, so the model knows from the beginning which skills are available.

The cost is about 50-100 tokens per skill, or roughly 600 to 1,200 tokens for Tomasz's twelve. The full instructions stay out of context until a skill is activated.